**Q: I've written dozens of specs and know exactly how detailed a good one should be, but it's hard to put into words. How do I convey that standard to Claude Cowork?**

Show it an example. Place a PRD (product requirements document) you already trust in the working folder, and point Claude Cowork at it in the prompt, as in "match the depth of PRD-bulk-export.docx." That file hands Cowork your quality bar. Cowork matches the structure and depth of the document you named instead of guessing at both. A recent PRD whose depth you like is the one to choose, and a single one is enough: one PRD you like is among the inputs that move the draft further than rewording the prompt does.